**Two money-related stops that a runbook should separate**

An animal shelter network drafts adoption listings with Claude, and its engineer is writing on-call notes. The draft has one line, "out of budget: wait", which lumps together two different events on Claude Models on Google Cloud (Anthropic managed).

The first is the monthly spend cap that comes with the Start, Build, and Scale usage tiers. When the organization reaches it, API usage pauses until the next month. Getting access back sooner, or a larger cap, means requesting higher limits.

The second is a spend limit that the organization chose itself in the Claude Console. Once it is reached, requests return the spend limit error. Limits are managed at `platform.claude.com/spending/spend-limits`, which also shows the tier's cap.

The notes should add that recent usage can take a few hours to count, so either stop can arrive late, and the extra usage is billed.